**Q: How much downtime should I plan for when switching a customer's billing between two of their Claude organizations?**

The gap lasts from the moment you unlink until your back end exchanges the code from an approval for the other organization. With Linked billing, part of the Claude Platform OAuth beta, requests that bill the customer are refused for that whole window. Approval alone doesn't close it, because the code exchange has to happen too.

The length therefore depends mostly on how soon someone approves. Begin the move only when a person holding the Admin or Billing role in the other organization is ready to approve. If that person is away for two days after you unlink, customer-billed requests are refused for those two days.